`config.networking.allowed_hosts` is the path to the list of particular hosts that a Claude Managed Agents environment permits under limited networking (beta `managed-agents-2026-04-01`). The value is an array of host names. It appears next to `type`, `allow_package_managers` and `allow_mcp_servers` in the body sent to `POST /v1/environments`:

```json
{
  "name": "restricted-env",
  "config": {
    "type": "cloud",
    "networking": {
      "type": "limited",
      "allow_package_managers": true,
      "allow_mcp_servers": true,
      "allowed_hosts": ["api.example.com"]
    }
  }
}
```